**My understanding is that a deny from our Inference hooks server lives only in our own logs. Correct?**

Not correct. Anthropic records it too. Whenever your AI security server (the HTTPS service that returns verdicts for Inference hooks, a feature limited to Claude Enterprise organizations) denies a request, a compliance activity named `inference_hooks_request_denied` is recorded. It appears in the Activity Feed and carries the `reference_id` your server returned, which lets you match it to your records.

Two cases are not denials. A webhook failure, such as a timeout or a non-200 status, never becomes a deny; your organization's failure handling setting decides whether that request is blocked. And while the circuit breaker is tripped after sustained failures, Anthropic stops contacting your server and records no per-request Inference hooks activities.